**`mcpdo` elicitation on an interactive terminal**

`mcpdo`, the experimental command-line client in the `@modelcontextprotocol/inspector` package, prompts inline when it runs on an interactive TTY and a Model Context Protocol (MCP) server asks a question in the middle of a call. Such a question is an elicitation. It can arrive as a legacy `elicitation/create` request, as a modern MRTR round, or as a task that reaches `input_required`. In form mode, `mcpdo` shows one prompt per field and adds a review step. In URL mode, it prints the URL and waits until you confirm that you finished.